A ski rental shop pastes its return policy into the prompt string, right above the customer's question, and can't tell which line an answer came from. The citations feature of the Claude Messages API needs the policy as its own `document` content block, beside a `text` block holding the question. In the Python SDK:

```python
client = anthropic.Anthropic()

response = client.messages.create(
    model="claude-opus-5-6",
    max_tokens=1024,
    messages=[
        {
            "role": "user",
            "content": [
                {
                    "type": "document",
                    "source": {
                        "type": "text",
                        "media_type": "text/plain",
                        "data": "Skis are due back by 5 pm. Helmets are free.",
                    },
                    "title": "Return Policy",
                    "context": "Posted at the rental counter.",
                    "citations": {"enabled": True},
                },
                {"type": "text", "text": "When do I return my skis?"},
            ],
        }
    ],
)
print(response)
```

Both blocks go in the user message's `content` list. The `source` has type `text` and media type `text/plain`, with the policy in `data`. Only the text in `source` can be cited. The optional `title` and `context` fields are passed to the model but are not used toward cited content.